**Message-object dumps as a capture method**

A message-object dump writes out the conversation structures that an application keeps in its own types. It is a weak basis for diagnosing preserved thinking, the Claude API mechanism that ties each `thinking` block's `signature` to the conversation that produced it on models such as Claude Fable 5.2. The dump conceals re-serialization, meaning changes introduced when history passes through the app's types and back into a request, and the check catches exactly those changes. A usable capture contains the JSON as it went over the wire.